**I've used Vim for years and my fingers keep reaching for its keys in the Claude Code prompt. Did Anthropic add anything for that?**

Claude Code gained Vim bindings for text input in version 0.2.34, released April 2, 2025. Vim bindings are key bindings modeled on the Vim editor, applied here to the text you type into Claude Code. The release gave two ways to enable them, the `/vim` command or the `/config` command:

```
/vim
```

Two later releases added related keys. Version 0.2.61 (April 2, 2025) let users navigate menus with vim-style keys (j/k), and version 0.2.105 (May 8, 2025) added word movement keybindings for Vim.